At a board meeting, a chief risk officer is asked how long the company's most serious security holes stay unpatched. The honest answer is days, sometimes weeks, and he goes looking for evidence that anyone has shortened that window.

One reported result comes from Cogent, a cybersecurity startup that builds security agents with Claude. According to the Cogent case study on claude.com, its customers cut the time that critical vulnerabilities remain open by 97%. The study describes remediation cycles, the stretch from exposure to fix, shrinking from days or weeks to minutes. Cogent reaches this by automating investigation, prioritization and remediation, with Claude as the reasoning layer at each step. The 97% figure is the case study's claim about Cogent's customers.